Instructions written for the Claude Console won't guide someone whose setup happens in AWS. That is why a Bedrock user with a question about Safety Cases, keys, or storage skips the other pages of Anthropic's guide to Enterprise Frontier Safeguards (EFS), since those pages describe the Console. On Amazon Bedrock, where EFS is in beta, all three subjects are looked up in the same document used for setup: AWS's EFS setup guide (https://docs.aws.amazon.com/bedrock/latest/userguide/anthropic-efs-enterprise-data-controls.html).